**Share targets and reach values for Plugins in the Claude API**

The owner of a member-owned Plugin can give shares to every member of the organization, to an RBAC Group, or to one member. The Claude API's Plugins resource has three target types for sharing, `PluginTargetOrganization`, `PluginTargetRBACGroup` and `PluginTargetOrganizationMember`, and their union is `PluginShareTarget`. Another set of three, the strings `"contained"`, `"privileged"` and `"remote"`, belongs to a different type in the same resource, `PluginReach`.